Family-history narratives in a genealogy app are written by Fable 5.1, and since launch day every call has failed. The developer has checked the JSON several times and finds nothing wrong. The response is `400 invalid_request_error` with this message: "In order to access this model, your organization or workspace must have data retention enabled."

The payload is not the cause. Fable 5, 5.1 and 5.2 and Mythos 5, 5.1 and 5.2 require 30 days of data retention. When the organization or workspace is set to zero data retention (ZDR), or to any period shorter than 30 days, all requests to these models return that 400, including perfectly valid ones.

The developer should look at the retention configuration of both the organization and the workspace before touching the request body again. Running these models with ZDR is possible only if Anthropic expressly authorizes it.